**Q: Does the Rust SDK's CLA apply to later pull requests too? And does Anthropic promise anything back?**

Yes to both. Under the Individual Contributor License Agreement (CLA) v2.2 for the Anthropic SDK for Rust, you accept its terms for Contributions "present and future" that you submit to Anthropic, PBC, so work you send later falls under the same terms. In return, Anthropic, PBC commits not to use your Contributions in a way that is contrary to the public benefit or inconsistent with its bylaws. The bylaws that count are the ones in effect at the time of the Contribution.